**Doing a permissions audit. Our Claude OAuth app carries `org:billing_attribution`. If we drop it now and regret it, can an Admin restore it later?**

No. Removing `org:billing_attribution` on the app's **Permissions** tab in the Claude Console is final, and you can't add it back.

That scope is the deprecated one for Linked billing, the beta feature of Claude Platform OAuth that bills your customers' own Claude organizations for usage in your product. It can appear on OAuth apps created before `billing:attribution` existed. Customers who approved only the deprecated scope have no token of their own and are billed only as your operator service account. To give them tokens, turn on `billing:attribution` and **Offline access**, make sure that the app has a default workspace, and have them approve again with `billing:attribution offline_access`.